So that a user can read and change a demand letter before a Word document is finalized, the draft first appears in the chat as plain text that is easy to read. Rounds of edits happen there, and the user's approval is what triggers saving the .docx to disk. Claude follows this order under the `/demand-draft` skill of the litigation-legal plugin in Anthropic's claude-for-legal repository.